At a video-captioning startup, Leila's customers want a bar that fills up as their job advances. Her tool knows roughly how much of the work each step represents, but she has no idea how to pass those numbers out before the function returns.

Progress notifications in the Model Context Protocol (MCP) carry exactly those numbers. With the Python MCP SDK, a tool function calls `context.report_progress()` on the `Context` object it receives, passing a current value first and a total value second:

```python
await context.report_progress(20, 100)
```

This call reports 20 out of 100. After a later step, Leila can await `context.report_progress(70, 100)` to move the figure forward. Drawing the bar is the client application's responsibility, handled in the progress callback it supplies when calling the tool.